**Before you send it: a checklist for an eval audit report**

Run through these questions once you have audited an eval that compares Claude API models, prompts or configurations and have a draft report ready.

**1. Does the top of the report hold the defects that can make the numbers misleading?** Seven kinds lead whenever they are present:

- infrastructure errors counted as failures
- "no answer" treated as the same thing as "negative"
- ground truth (the expected answers) that is reachable
- gold answers derived from one of the models under comparison
- a train/test split chosen by score
- a noise floor, meaning the half-width of the paired-difference 95% confidence interval on the target metric, that is larger than the effect being sought
- a judge, the model that grades outputs, that is non-deterministic

**2. Do the milder problems follow rather than lead?** An issue that adds noise or limits generality, yet would leave every conclusion standing, ranks below those seven and goes further down.

**3. Can the reader open the evidence for each item?** Every finding should point to a file, a function, a case ID or a transcript line. Go back and locate one for any item that lacks it.

**4. Is the list short?** Write down the decision that the eval's user faces, for example whether to ship a new system prompt. Keep the handful of findings that matter for that decision. A catalogue of every departure from an ideal eval buries those few, so an item that has no bearing on the decision can be cut even when it is accurate.